A team may want to pick up newer client releases while holding its Claude API version steady. In C#, this is possible by staying inside one major version. A project on 13.0.0 of the `Anthropic` NuGet package sends requests under `2026-10-21`, and a later release that still begins with 13 does the same, because the API version was fixed by what was current when major version 13 was released. The updates with this property are the minor and patch upgrades of the Anthropic C# SDK.